Moving calls out of the sandbox is the main remedy for the Claude API restrictions on Claude Managed Agents (beta) cloud sandboxes with `limited` networking. Start by finding the calls that the restrictions affect, then relocate them. If one can't be moved, check whether you can trust the organization that owns its credential instead. Warning: do not replace another organization's key with an API key or access token from the organization that runs the session.